**`MEMORY.md` in a Claude Code subagent's memory directory**

`MEMORY.md` is the file in a Claude Code subagent's memory directory whose beginning is placed into the subagent's system prompt when memory is enabled through the `memory` frontmatter field. The amount included is the first 200 lines or 25KB, whichever limit is reached first. Along with it come instructions to curate `MEMORY.md` if it grows past that limit. The system prompt also carries instructions for reading from and writing to the memory directory.